The start (host) pattern for Zoom's Android Meeting SDK, described in the partner-built Zoom plugin in Anthropic's knowledge-work-plugins repository, begins on the backend. There the host token, called `ZAK`, is resolved along with a role-aware signature. The Android app then executes the start flow, and the pattern has it validate host privilege errors explicitly.